**Where an agent finds attachments and leaves deliverables**

An agent can read an attached file in its sandbox but can't change it in place, and results are downloadable when it saves them in the directory meant for output. A self-hosted Claude Managed Agents server with the preview Files API and sandbox copying handles both transfers and tells the agent about the output directory itself. Files attached as session resources show up under `/mnt/session/uploads`, while downloadable results belong under `/mnt/session/outputs`.